`tool_choice` is set to `none` on each session replay sent by `/claude-api preserved-thinking-migration`, so no tool runs during a replay. Each one also requests only a few output tokens. The subcommand, part of the `claude-api` skill in Claude Code, replays captured sessions to see which conversations lose `thinking` blocks. Replays are still real Messages API requests, billed at the model's normal rates, and the skill states the cost and asks for approval before sending them.